**Q: For my Claude Tag gateway's audience I was going to use the full URL with the path and a trailing slash, since that's what we route on. Fine?**

No, that form won't work. A Claude Tag gateway's audience value is its public address in one strict shape: `https://` followed by the host name in lowercase, on the standard port, with no path, no query string and no trailing slash. An example is `https://gateway.example.com`. The console accepts nothing else when you connect the gateway. This string is the exact value that the `aud` claim of every Claude Tag identity token sent to your gateway will carry. In the `claude-tag-wif-gateway-sample` code, you put it in `config.yaml` under `audience`.